Marisol builds a desktop coding assistant in TypeScript. The window opens immediately, but the user only picks a project folder a few seconds later, and she wants a Claude Code process already waiting by then.

The TypeScript Agent SDK offers `prewarm()` for this case. It is an alpha function and requires SDK v0.3.282 or later. It starts a Claude Code process as a spare, meaning a process not yet bound to any session. Marisol calls it on application boot, then calls `claim()` with the prompt and the folder once the user has chosen, and iterates the result:

```typescript
import { prewarm } from "@anthropic-ai/claude-agent-sdk";

const spare = await prewarm({ options: { maxTurns: 3 } });

const claimedQuery = spare.claim({
  prompt: "What files are here?",
  options: { cwd: "/path/to/project" },
});

for await (const message of claimedQuery) {
  console.log(message);
}
```

A claim can fail, so finished code also catches errors on `spare.claimed` and around the loop.